Why might the same multi-step research prompt pause sooner in a live call than in a bulk job? A synchronous Messages API request has an open connection to maintain, while a batched request has none. The server-side loop that runs Claude's server tools is identical in both, yet the batched one can fit more iterations into a turn. A pause remains possible either way: results from the Message Batches API can still end with `stop_reason: "pause_turn"`.